**Is Save the point of no return?**

*I'm nervous. I've picked my KMS key for a Claude Platform on AWS workspace and my cursor is on Save. Does that click lock it in?*

There's one more stage after it. Once you click **Save**, the Claude Console has you select a checkbox confirming that you have read the documentation for customer-managed encryption keys (CMEK), and then you click **Confirm**. Use that moment to recheck the key and the workspace, because the attachment can't be undone: the key can't be removed or replaced. After confirming, you see **Workspace settings updated.** Once the key takes effect, AWS CloudTrail records the calls made to it. Attaching also turns on Access Transparency for the workspace unless it's already on, and that can't be turned off.